To check how Anthropic's Static Application Security Testing (SAST) tool performs on one particular GitHub pull request, a developer can use an evaluation utility kept in the same repository as the tool. That repository is anthropics/claude-code-security-review on GitHub, and the utility works on individual pull requests. It sits in the `claudecode/evals` directory, where its README gives it the name SAST Evaluation Tool.